**Silence in a channel shared with another company**

An account manager at an agency mentions @Claude in the channel her team shares with a client, and nothing comes back. She also hoped Claude could drop a status note into a channel in the client's own workspace.

Claude Tag (Claude in Slack) has limits at the workspace boundary. It can post into other public channels, under rules that depend on where you ask, but it can't post into a channel in a different workspace. The note for the client's workspace is therefore not something Claude can deliver.

The shared channel is a Slack Connect channel, meaning one shared with another company. Claude answers in such a channel only if an Owner or a Claude Tag admin has turned it on there, and then it works with limited access. The account manager should ask an Owner or a Claude Tag admin to enable it for that channel.